Why does asking Claude for a conversation summary through the `compaction` parameter take an extra header? The feature, on-demand compaction, is in beta on the Messages API. Until experimental features and new model capabilities join the standard API, developers reach them through beta headers. For on-demand compaction, the one to send is `compact-2026-09-04`.